**Self-test: Claude API request settings from summer 2024**

Answer each question before reading the response beneath it.

**1. A request to Claude Sonnet 3.5 on July 20, 2024 needed an output of up to 8,192 tokens. What did it have to include?**

It needed the beta header that Anthropic introduced on July 15, 2024:

```
anthropic-beta: max-tokens-3-5-sonnet-2024-07-15
```

**2. Would the same request have needed that header on August 25, 2024?**

No. As of August 19, 2024, outputs of 8,192 tokens on Claude Sonnet 3.5 were out of beta, and the `max-tokens-3-5-sonnet-2024-07-15` header was no longer a requirement.

**3. Did either announcement extend 8,192-token outputs to other models?**

Neither did. The July 15 and August 19, 2024 announcements both named Claude Sonnet 3.5 alone.

**4. What changed on the API side on August 22, 2024 so that the SDK could be used in browsers?**

Anthropic began returning CORS headers in Claude API responses. CORS stands for cross-origin resource sharing.

**5. What did the developer have to do to turn on browser use?**

The developer had to set one option to `true`:

```
dangerouslyAllowBrowser: true
```

**6. Where did each of the two settings go?**

They belonged in different places. The `anthropic-beta` value was a header that unlocked longer outputs during a beta that ran from July 15 to August 19, 2024. The `dangerouslyAllowBrowser` option was set in the SDK instantiation, the point where the code creates the SDK client, and it enabled use of the SDK in browsers.